On her first day wiring up a gardening advice bot, a developer runs into two Claude API errors. The first request returns a 404. After she fixes that, the next returns a 400.

The 404, a `not_found_error`, came from a mistyped model ID. The `model` value has to be a valid ID such as `claude-opus-5-6`.

The 400 came from the bot's welcome line. She had placed the greeting at the top of `messages` with role `assistant`, but the first message must have role `user`. A corrected request body looks like this:

```json
{
  "model": "claude-opus-5-6",
  "max_tokens": 1024,
  "messages": [
    {"role": "user", "content": "When should I prune roses?"}
  ]
}
```

Neither status is retryable, so each one needs the request itself to change.